`suppress_notification: true` turns off an email that Anthropic otherwise sends by default. In the Claude Enterprise Spend Limits API, a member is emailed when their spend limit increase request, their request for a higher limit, is approved or denied. The option is passed on either `POST /v1/organizations/spend_limit_increase_requests/{id}/approve` or `POST /v1/organizations/spend_limit_increase_requests/{id}/deny`. A typical reason to use it is that the organization's own system already notifies the member.